`inferenceFoundryApiKey` is the configuration key for API-key authentication in Claude Desktop on 3P (third-party) with Microsoft Foundry. It holds the API key that the app uses to reach Microsoft Foundry. This approach is the simplest way to start, and it fits a proof of concept or a single team. It provides no per-user identity, because the key is a shared, long-lived secret that is distributed in the managed profile.